**The revision stamp: `CLAUDE-SECURITY-REVISION-<commit>.json`**

The revision stamp is a JSON file in the `CLAUDE-SECURITY-<timestamp>/` results directory of a Claude Security plugin scan in Claude Code. It records four things:

* the commit that was scanned
* the scan effort, meaning how deep the scan went
* whether the scanned tree included uncommitted changes
* how thoroughly the run was verified

For a scan of a directory outside version control, `UNVERSIONED` is stamped where the commit would be.